Fast mode in Managed Agents on the Claude API is available for Claude Opus 5.5 and in research preview for Claude Opus 5. It speeds up output generation and is enabled with `speed: "fast"` on the agent's model object. Claude Fable 5.2 and Claude Mythos 5.2 are not on the Managed Agents list: their fast mode support on the Claude API is listed for the Messages API alone.